Contact the Anthropic account team before clearing or re-attesting an older attestation on the Security posture page in claude.ai if its written answer might be needed. Clearing removes that answer, and a new attestation that saves successfully can remove it too. The risk applies to attestations made before comment-blocking data-handling settings, such as those of a HIPAA-ready Enterprise plan, came into force, since these might carry a hidden comment that the page does not display.